**Q: In our third-party (3P) Claude Desktop deployment, can I let Claude read public web pages and reach npm without opening all outbound traffic?**

Yes. Claude Desktop v20.3155.1 (2026-12-24) added scoped entry forms to `allowedEgressHosts`. This entry lets chats and tasks open public pages:

```json
{"host":"*","tools":["WebFetch"]}
```

This one lets commands reach GitHub, npm and similar hosts:

```json
{"host":"$packageManagers","surfaces":["claude","code"]}
```

If your list contains no plain host, add the following entry, which keeps the rest closed:

```json
"none.invalid"
```

Use the first entry for web reading, the second for package and repository access, or both together. Update all devices to a version that has these forms before you put them in the list.